**Q: How much can I cram into a memory store's metadata on the Claude API? I want to tag stores with a bunch of labels.**

There are three limits on the beta Update a Memory Store endpoint, `POST /v1/memory_stores/{memory_store_id}`. The metadata may contain no more than 16 key-value pairs, each key must be 1 to 64 characters long, and each value can be at most 512 characters.

The 16-pair cap applies to the metadata as it stands after the change. Since keys you leave out of the request keep their values, existing pairs count toward the total. A store already holding 16 pairs needs a key removed, by setting it to `null`, to make room for a new one.